**Q: I can't remember what one of my Claude Code background sessions is called, but I know my first message mentioned the login page. Can agent view find it, even inside a group that I collapsed?**

Use the `n:<text>` filter, which Claude Code v2.1.287 added to agent view. It finds sessions by name or by first prompt, so a word from your opening message works:

```text
n:login
```

Collapsed groups won't hide the result. While any filter is active, groups that you collapsed expand to show their matches, and the first match is selected, so pressing `Enter` opens it. Agent view is the research-preview screen opened with `claude agents`, and versions before v2.1.287 may not behave this way.